Lucía is prototyping a market research agent for a coffee importer. It has to look things up online, read specific pages and run calculations on the numbers it finds. She has started sketching a search wrapper, a page downloader and a place to run scripts, and the list is growing.

Before building all three, she should look at Anthropic's built-in tools on the Claude Platform. They include web search, code execution and web fetch, which line up with her three needs. These tools run on Anthropic's infrastructure, so they extend an agent beyond the developer's own code, and Lucía does not run them on her machines.

The middle part of the Claude Academy course Claude Platform 101 shows how to extend an agent with these built-in tools, alongside Skills and MCP servers.